**Retrospective: the token cap that saved nothing**

A team running a bug-fixing agent on the Claude API lowered `max_tokens`, the per-response output limit, in the hope of trimming its bill. Spend per attempt fell at once. When the team later divided total spend by the number of bugs actually fixed, the saving had disappeared.

*What happened.* Claude is never shown the `max_tokens` value, so it could not plan a shorter answer around the new limit. It worked as before, and whenever it reached the cap the response broke off mid-thought with `stop_reason: "max_tokens"`. The harness then resent the same request with the same cap.

*Why this was predictable.* Anthropic saw the same pattern in its own coding runs. A tight cap truncated a large share of attempts, and few of those were solved. Each capped attempt was cheaper, but solves dropped in proportion, so the cost of a solved task did not improve.

*Corrections.*

1. The parameter went back to being a backstop. The team first read the target model's section of the Effort parameter documentation, because a `max_tokens` value recommended there replaces the general figure. Finding none for its model, it used the general value for agentic work, which is also the published starting point at `xhigh` or `max` effort:

```json
{ "max_tokens": 64000 }
```

2. Responses are now streamed, as responses of that size should be.
3. For long jobs where one truncated attempt is expensive, the cap may go as high as the model's maximum output.
4. The harness records `stop_reason: "max_tokens"` as a failed attempt and no longer retries at an unchanged cap.